A single-shot `query()` in the Claude Agent SDK throws in TypeScript, and raises in Python, after it yields an error result. One such result is `error_max_structured_output_retries`, the subtype reported when no valid structured output remained after multiple attempts. For this reason a loop that requests structured output sits inside `try`/`catch` in TypeScript or `try`/`except` in Python. Here `prompt` is the task string and `schema` is a JSON Schema object.

```typescript
try {
  for await (const message of query({
    prompt,
    options: { outputFormat: { type: "json_schema", schema: schema } }
  })) {
    // handle messages
  }
} catch (error) {
  console.error(`Session ended with an error: ${error}`);
}
```